**Q: How would I know how much to trust a row in the On-Call Kit's merge-queue correlation table? And where do past root causes live?**

Each row carries provenance, which is a count of how many times the pattern was seen plus the incident IDs. In the example merge-queue reference in Anthropic's anthropics/oncall-kit repository, where the IDs are fictional, the stuck-head row ends with "seen 3×: INC-104, INC-116, INC-126." The weakly supported rebase-churn row is flagged "seen 1×, unverified: INC-119." For known causes, the reference holds a single instruction: check `lessons.md` for entries tagged `#merge-queue` before theorizing.